Has a translation agency's glossary agent got to scan each reply for searches that were postponed? Its developer drafted a function for that after adding web search beside the terminology lookup.

The function is unnecessary with the Claude Messages API. A loop that treats every `tool_use` response alike handles a waiting server tool correctly. It returns the response's `content` unchanged as an `assistant` message, adds a user message of only `tool_result` blocks (one per client tool call, meaning a call the app's code runs), and sends the same `tools`. The API adds those results to Claude's unfinished turn, runs the waiting server tool, and continues.

History needs care afterward: the first response, the `tool_result` message and the next response remain three separate messages, in that order. A `container` ID or `mcp_servers` must be resent when they apply, and requests with Resumable Messages (beta) follow that feature's steps.